**Q: The Claude Code installer just sits there forever on my work laptop at the office. What should I tell IT, and can I get around it myself?**

When the Claude Code installer hangs or fails behind a corporate network, the likely cause is that the download host, `storage.googleapis.com`, is blocked. You can try fixing it yourself by setting your proxy first and then running the installer again:

```bash
export HTTPS_PROXY=http://proxy.example.com:port
```

Replace the example host and port with your company's proxy address. If setting a proxy is not possible for you, ask your IT team for the offline package.